# Why a permitted label can sit inside a product that still needs branding work

Anthropic's branding guidelines for partners integrating Claude Managed Agents (beta) operate at two levels: the individual words a product uses for Claude, and the impression that the whole product leaves. Passing at one level does not settle the other.

At the level of words, the rules are concrete. A dropdown entry should preferably read "Claude Agent". The bare word "Claude" is acceptable when the menu around it is already labeled "Agents". "Claude Code" and "Claude Code Agent" are not allowed, even when the partner's agent spends its time writing software and the phrase seems descriptive.

At the level of appearance, the product should carry its own branding. It should not appear to be Claude Code, Claude Cowork, or any other Anthropic product. One specific form of imitation is named outright as prohibited: Claude Code-branded ASCII art, together with visual elements that mimic Claude Code.

Consider a code-migration service whose dropdown correctly offers "Claude Agent". Selecting that entry opens a console pane that the designers modeled closely on Claude Code so that it would feel familiar. The label complies, yet the pane breaks the rule on mimicking visuals and works against the expectation that the service look like the partner's own product. The fix is to restyle the pane in the service's own visual identity and leave the dropdown text alone.

Some designs will not be so clear-cut. A partner that cannot decide whether an interface complies should take the question to the Anthropic sales team at https://www.anthropic.com/contact-sales.